Rafael maintains a few personal add-ons for Claude Code. His chimes worked until he installed a coworker's color theme. Since then the sound has been gone, and so has the speaker button in the Desktop app's title bar.

Theme sound (Code tab, Claude Code v2.1.329 or later) disappears when any mod in the session makes a later `$.theme.set` call without `sound`, or calls `$.theme.clear()`. The button goes with it, unless the app is showing it for a clip from `$.audio.play`. A visible button therefore doesn't prove that the theme's sound survived.

Rafael turns off the other mod that sets a theme. In his own mod he passes `sound` together with the rest of the theme, here `look`, in one call:

```javascript
const look = { overrideColorScheme: 'dark' }
const sound = {
  cues: {
    done: { layers: [{ wave: 'bell', notes: ['C5', 'E5', 'G5'], step: 0.15, gain: 0.3 }] },
  },
}
await $.theme.set({ ...look, sound })
```